**Three ways to see Claude Cowork activity, compared**

Anthropic's announcement of April 9, 2026 described three places where an admin can observe how Claude Cowork is being used: the admin dashboard, the Analytics API, and events emitted through OpenTelemetry (OTEL).

| | What it shows |
|---|---|
| Admin dashboard | Claude Cowork sessions and active users across various date ranges |
| Analytics API | Per-user Claude Cowork activity, skill and connector invocations, and DAU/WAU/MAU (daily, weekly and monthly active users) alongside existing Chat and Claude Code figures |
| OpenTelemetry | Events for tool and connector calls, files read or modified, skills used, and whether each AI-initiated action was approved manually or automatically |

The first two make up usage analytics. The dashboard gives counts of sessions and active users, and the Analytics API goes deeper, down to the individual user and to the skills and connectors being invoked. Its active-user figures sit next to those for Chat and Claude Code.

OpenTelemetry reports individual events. It is available on Team and Enterprise plans, and admins configure it from the admin console. The events are compatible with standard SIEM (security information and event management) pipelines like Splunk and Cribl. They also connect to another Anthropic interface: a shared user account identifier lets an admin correlate OTEL events with Compliance API records.